`/create-access-rule` is a slash command in the Zscaler plugin for Claude, the marketplace plugin for managing the Zscaler cloud security platform. The command creates an access policy rule in ZPA, Zscaler's private access product. The rule is built with v2 conditions, and its purpose is application access control.